"Setting up Claude's workspace" is a message that can appear when you start Claude Cowork, the feature on paid Claude plans that executes complex, multi-step tasks for you. The message is expected. It indicates that Cowork is updating to the most recent version in order to apply any fixes and improvements, so seeing it is part of normal operation.